Hedged requests and limits address different causes of slow outliers on the Claude API, so the cause has to be found first. A hedge, a second attempt for a task that reaches a deadline, fits variance; it adds that second attempt's cost for each task that gets to the deadline. Limits and signals fit tasks that are slow because the work is long, and a stop that fires costs an answer.